**A teammate told me every `anthropic-*` header is mandatory when fetching a Message Batch's status from the Claude API. True?**

No. The beta reference for Retrieve a Message Batch (`GET /v1/messages/batches/{message_batch_id}`) lists three headers and marks all of them optional:

- `anthropic-version`, a string
- `anthropic-beta`, an array of AnthropicBeta values
- `anthropic-workspace-id`, a string

In the example calls, `anthropic-version: 2026-10-21` is sent on the Claude API, on Claude Platform on AWS and on Google Cloud (Anthropic managed). The `anthropic-workspace-id` header appears only in the Claude Platform on AWS example, and none of the three examples sends `anthropic-beta`. Credentials are a separate matter: the Claude API example authenticates with `Authorization: Bearer $ANTHROPIC_API_KEY`.